**I was under the impression that Claude's history-editing enforcement only hits some accounts. Ours is old, so are we exempt on Claude Fable 5.2?**

Your account isn't exempt. The history-editing enforcement tied to thinking block binding applies to every account on four models: Claude Opus 5.6, Claude Sonnet 5.6, Claude Fable 5.2 and Claude Mythos 5.2. If your application edits conversation history, expect the enforcement on any of them.

The related thinking block-binding controls, `thinking.block_binding` and `input_transformations`, are a beta enabled by `thinking-binding-controls-2026-08-01` on the Claude API, Claude Platform on AWS, Amazon Bedrock and Vertex AI, with Microsoft Foundry unconfirmed. Use strip-and-retry wherever that header is rejected.